Retrying later is the normal advice when a Claude request with a JSON output schema is stopped at the compilation step. That applies both when the organization's compile time share is exhausted (429 `rate_limit_error` with code `schema_compilation_rate_limit_exceeded`) and when the API is busy compiling schemas (529 `overloaded_error`). There is one setting where the API takes on that work, trying the request again up to the moment of expiry. That setting is a batch, in which retries continue until the batch expires.